**Q: How do I control how hard Claude works for an agent I manage in Terraform, and what happens if I don't set it?**

Set `model.effort` on the Anthropic Terraform provider's `anthropic_beta_agent` resource. It controls how hard Claude works on each inference call, and the options are `low`, `medium`, `high`, `xhigh` and `max`. Each level is written as a nested block rather than a string:

```terraform
model = {
  id     = "claude-opus-5-5"
  effort = { high = {} }
}
```

The effect of omitting it depends on the operation. On create, leaving `effort` out resolves the per-model default. On update, leaving it out keeps the stored value unchanged, unless the model `id` changes.